`ant auth login --profile work` signs Claude's `ant` CLI in under a profile named `work`, creating that stored sign-in if it is missing, and makes it the active profile. Naming the profile in the `ANTHROPIC_PROFILE` environment variable at sign-in activates it too. The active profile serves every command that doesn't name one, and `ant auth login` is no exception. It is `default` up to the point when some other profile is made active.

```bash
ant auth login --profile work
```